**Checking my notes: `zoom/meetingsdk-auth-endpoint-sample` is the one that makes signatures, and `zoom/meetingsdk-web` is the SDK's own code. Do I have that right?**

You do. The Zoom Meeting SDK Web skill, found in the partner-built Zoom plugin in Anthropic's knowledge-work-plugins repository, describes `zoom/meetingsdk-auth-endpoint-sample` as a signature generation backend. A signature is the value that a web page fetches from a backend and passes when it joins a meeting through the Meeting SDK, and the skill lists a missing backend signature endpoint among common failure points. As for `zoom/meetingsdk-web`, the skill describes that GitHub repository as the SDK source with `helper.html`.